Prompts, skills and context only represent a task, while the task itself is carried out in a codebase or the real world, under actual constraints. Wherever the two differ, Claude needs to make a decision from its best guess about the user's wishes, and larger amounts of work can bring more such moments. This is the map-and-territory analogy used by the author of "A field guide to Claude Fable 5," a Claude Code article dated July 6, 2026. What the user supplies is the map, the place of work is the territory, and the gap is named "unknowns."